**Q: I keep mixing up Zoom's dashboard feedback and satisfaction endpoints because the names are so alike. Could you sort out which scope goes with which?**

There are five, and the granular OAuth scopes reference in the partner-built Zoom plugin (Anthropic's knowledge-work-plugins repository) assigns each its own scope:

- List client meeting satisfaction uses `dashboard:read:meeting_survey`.
- Get Zoom meetings client feedback uses `dashboard:read:meeting_feedback`.
- List Zoom meetings client feedback uses `dashboard:read:list_meetings_feedback`.
- Get post meeting feedback uses `dashboard:read:post_meeting_feedback`.
- Get post webinar feedback uses `dashboard:read:post_webinar_feedback`.

The satisfaction endpoint is the least obvious one, since its scope says `meeting_survey`. Every scope here carries an `:admin` or `:master` suffix, for instance `dashboard:read:meeting_survey:admin`.